**Preparing request one so that mid-task reports have somewhere to go**

Before the user's first task is sent, an application using Claude API async tools can arrange for reports that Claude makes ahead of a `wait` call to be displayed. Its system prompt might say: "When you report on a finished call and will then wait for another, use the messaging tool. When no call is running, answer in normal text." That instruction needs a matching declaration in `tools`, present from the first request like the wait tool's. The declared tool is one that sends the user a message; `send_to_user` is the sample.